**Fifteen marketing channels compared by effort**

The Channel Selection Guide in the campaign-plan skill, part of Anthropic's marketing plugin in the knowledge-work-plugins repository, lists five owned, five earned and five paid channels. Each has an effort rating and a set of uses it is best for. The table sorts them by effort. SEO stands for search engine optimization and SEM for search engine marketing.

| Effort | Type | Channel | Best for |
|---|---|---|---|
| Low-medium | Owned | Email | Nurture, retention, announcements |
| Low-medium | Earned | Reviews/ratings | Credibility, SEO, consideration |
| Low-medium | Paid | Display/programmatic | Awareness, retargeting |
| Medium | Owned | Blog/website | SEO, thought leadership, education |
| Medium | Owned | Organic social | Awareness, community, brand building |
| Medium | Earned | Guest content | Audience expansion, SEO, credibility |
| Medium | Earned | Community | Awareness, trust, feedback |
| Medium | Paid | Search ads (SEM) | High-intent lead capture |
| Medium | Paid | Social ads | Awareness, retargeting, lead generation |
| Medium | Paid | Sponsored content | Thought leadership, lead generation |
| Medium-high | Earned | Influencer/partner | Audience expansion, trust |
| High | Owned | Webinars | Education, lead generation, product demos |
| High | Owned | Podcast | Thought leadership, brand awareness |
| High | Earned | PR/media | Awareness, credibility, launches |
| High | Paid | Events/sponsorships | Relationship building, brand |

Each of the three types has exactly one low-medium option, and no channel in the guide is rated simply low. Medium is the largest group, with seven channels. Influencer/partner work is alone at medium-high.

The same purpose can carry different effort ratings. Thought leadership is medium effort through a blog or sponsored content and high effort through a podcast. Credibility ranges from low-medium with reviews and ratings, to medium with guest content, to high with PR and media.